**Q: We call Claude on Amazon Bedrock (bedrock-runtime) with Converse. Can I drop a system message into the middle of the chat history to change instructions?**

Not through Converse. The feature you're describing is mid-conversation system messages: entries with `role: "system"` placed inside the `messages` array at the point where a new instruction starts to apply. On Amazon Bedrock (bedrock-runtime), they are available in the Messages API through InvokeModel only.

To use them there, send the request through InvokeModel with a model that supports the feature on that platform, such as Claude Opus 5.6 or Claude Sonnet 5.6. The new instruction is then applied as a system instruction, and the cached prefix ahead of it stays unchanged.